# Self-test: Helm releases and MCP tunnel setup

These questions cover rerunning setup for a Claude Enterprise MCP tunnel installed with Helm. They assume the install name `mcp-tunnel` and a `values.yaml` file; substitute your install name if it differs. A research preview tunnel must be on release 3.0.0 or later. CA means certificate authority.

**1. This command lists one entry, a failed revision 1. What comes next?**

```bash
helm history mcp-tunnel -n mcp-tunnel
```

*Answer:* The first install failed. Uninstall the release, and then install the chart again.

```bash
helm uninstall mcp-tunnel -n mcp-tunnel
```

**2. Should you delete the `mcp-tunnel` Secret for a cleaner reinstall?**

*Answer:* No. The Secret can hold a CA that is already on the tunnel, and setup keeps that CA. The uninstall command in question 1 leaves the Secret in place. The same warning covers that Secret on Argo CD and `data/` on Docker Compose.

**3. A `helm upgrade` failed. Do you uninstall here too?**

*Answer:* No. The release stays installed, and you repeat the same `helm upgrade`.

**4. Nothing failed, but a fix tells you to run setup, and you use your own CA. How?**

*Answer:* Leave the release installed and apply the change. Add `--set setup.force=true` after `-f values.yaml` to run setup.

**5. Setup has passed. Is the repair over?**

*Answer:* Not yet. If setup interrupted an install or a procedure, finish it. If it interrupted nothing, check whether to switch to a CA that setup added.

**6. In which of these cases is the release uninstalled?**

*Answer:* Only in the first, where the history shows a failed revision 1 and nothing else.